A user sends a follow-up message while a Claude Managed Agents agent has a `bash` command running and another call waiting on approval. With the right setting, the agent answers the message and continues its other work, and the approval blocks nothing except its own call. Extra cost is possible, and the behavior can be disabled. The feature is called async tools, and enabling it is generally recommended.